Warehouse supervisors at a food distributor log in to their Windows PCs with their work accounts each morning. When they connect their mail to Claude Desktop, a window asks which account to use, and several of them call the IT administrator to ask what to pick.

The window is the system account picker, shown during brokered sign-in to the local Microsoft 365 connector in Claude Desktop on 3P. Brokered sign-in goes through the operating system's identity broker. To skip the picker, the administrator sets the `microsoftAuthDefaultAccount` configuration key to `enabled`. Sign-in then uses the work account that is already signed in to Windows.

The key has requirements, and there are cases where users still get the picker. Its reference entry lists both, so she checks it before telling supervisors that the prompt is gone.